# Decision guide: the earliest Anthropic TypeScript SDK release for each client need

A team maintaining an old integration with the Claude API may need to know which release of the Anthropic TypeScript SDK (anthropic-sdk-typescript) first offered a given client feature. The client is the part of the SDK that sends requests, and five of its features arrived between July and August 2023.

| Need | First release | Release date |
|---|---|---|
| Pass in a custom `fetch` function | 0.5.4 | 2023-07-11 |
| Pass a `signal` request option | 0.5.5 | 2023-07-13 |
| Import the `ClientOptions` interface | 0.5.7 | 2023-07-19 |
| Access the raw response object | 0.6.0 | 2023-08-12 |
| Have the client detect browser usage | 0.6.0 | 2023-08-12 |

**Supplying your own `fetch`.** Version 0.5.4 is the floor, because that release added support for handing the client a custom `fetch` function.

**Cancelling with a signal.** Two days later, 0.5.5 let callers include `signal` among a request's options, so 0.5.4 is too old for this need.

**Typing client configuration.** Code that refers to `ClientOptions` by name depends on 0.5.7, the release that exported the interface.

**Reading the underlying response.** None of the 0.5.x releases above covers this need. Support for accessing the raw response object came with 0.6.0.

**Running in a browser.** Detection and support were separate steps. In 0.6.0 the client began to detect browser usage, while support for browser usage was added much later, in 0.27.0 on 2024-08-21.

When several needs apply, the latest release among them sets the minimum. A project that wants a custom `fetch`, a `signal` and the raw response object needs at least 0.6.0.